**`CA:TRUE` is set. Is that all the tunnel checks on a CA?**

*Building our certificate profile for MCP tunnels. `BasicConstraints` is there, though non-critical.*

Non-critical won't do, and more extensions are needed. When you issue your own CA for an MCP tunnel on Claude Platform (research preview), the certificate must have:

1. `BasicConstraints` with `CA:TRUE`, marked critical
2. `KeyUsage` that includes `keyCertSign`
3. a `SubjectKeyIdentifier` extension

The third item ties into your server certificate profile. The certificate that the tunnel proxy presents must contain an `AuthorityKeyIdentifier` extension matching the CA's `SubjectKeyIdentifier`. Teams using the setup component's generated certificates get compliant ones automatically.